**Checklist for hardening a Kubernetes federation rule for the Claude API?**

In Workload Identity Federation (WIF), a federation rule's `match` block decides which Kubernetes service account tokens can be exchanged for Anthropic access tokens. Keep it at the narrowest scope your use case allows, using four practices:

1. Pin both the namespace and the service-account name by writing `system:serviceaccount:<namespace>:<name>` in full, with no trailing `*`.
2. Always require an `audience`, and set the same value on the pod's `serviceAccountToken` projection.
3. Create one rule and one Anthropic service account per namespace instead of widening a single rule.
4. Scope issuers with inline JWKS (signing keys that you paste in) to one cluster. Where clusters share an issuer URL, register each cluster's keys as its own issuer.